A draft of the sign-off commentary, flags on positions close to a limit, and an explanation of what changed by desk and asset class are what one risk agent produces every morning. To get there, it takes in the firm's positions, sensitivities and market data, plus the output of coded checks the firm runs against its concentration limits, investment guidelines and risk limits. Anthropic describes this agent under the use case of drafting daily risk commentary in its guide "The AI investment firm".